# Incident review: a shared helper that broke memory store calls in Claude Managed Agents

**Summary.** After a refactor, every request our service sent to the memory store endpoints of Claude Managed Agents (beta) returned HTTP 400. Agent and session calls kept succeeding.

**The change.** An engineer wrote a helper that attached the beta header `managed-agents-2026-04-01` to every call made through the Anthropic SDK client. A beta header is a value sent in `anthropic-beta` that turns on a beta feature, and the engineer assumed one value covered the whole product.

**Root cause.** Managed Agents divides its endpoints between two values. The memory store endpoints accept `agent-memory-2026-07-22`, and the rest of the product accepts `managed-agents-2026-04-01`. On `client.beta.memory_stores.*` calls the SDK was already sending `agent-memory-2026-07-22`, so the helper's addition put both values on the same request. A memory store request with both is rejected with a 400.

**A false lead.** Sessions that attached a memory store were created normally throughout the incident, which made us doubt that headers were involved. The explanation is that the endpoint decides the header. Attaching a memory store happens through a session call, and session calls use `managed-agents-2026-04-01`, so the helper added nothing wrong there.

**Was the helper ever needed for these calls?** No. The SDK supplies `managed-agents-2026-04-01` by itself on six namespaces under `client.beta`:

- `agents`
- `environments`
- `sessions`
- `vaults`
- `deployments`
- `deployment_runs`

**Fix.** We deleted the helper. `client.beta.files` is outside that list of six, so our one file listing filtered by `scope_id` now passes the header at its own call site.